**My Anthropic telemetry destination shows no trace-specific URL in Terraform. Traces then go to the base URL plus `/v1/traces`, correct?**

Correct. The `anthropic_beta_telemetry_destination` data source in the Anthropic Terraform provider has two URL attributes. The top-level `endpoint_url` is the base URL of the destination's OTLP/HTTP endpoint. The nested `traces.endpoint_url` is the full URL that the API posts traces to, returned exactly as it was registered, and it is `null` when the destination doesn't have one. In that `null` case, the API takes the top-level `endpoint_url`, appends `/v1/traces`, and posts traces there. If `traces.endpoint_url` is set, the API posts to that full URL and does not append the per-signal path.